A supported advisor is required whenever a Messages API request to Claude Opus 5.6 (`claude-opus-5-6`) uses the advisor tool, which is in beta. The API rejects three groups as advisors: Sonnet models, Haiku models, and Opus models earlier than Claude Opus 5. All supported advisors return their advice in encrypted form. Code migrating from Claude Opus 4.8, 4.7 or 4.6, or from Claude Sonnet 5, must be updated wherever it reads the advice text.